Can a developer steer an agent midway through a graded task, and must they? In Claude Managed Agents, which is in beta, steering is allowed and never required. Once a session has an outcome (a target result that a grader checks against a rubric), the agent pursues it independently, revising until it either succeeds or has no iterations left. A developer who watches the agent build a DCF model and wants to give it direction along the way sends the session a `user.message` event.